**Checklist before changing a Claude plan that funds an API project**

Run through these items if your Claude API application depends on the monthly credits that a Claude Max, Ultra, or Team plan deposits in a linked Claude Console organization.

**Leaving the plan**
- [ ] Confirm when the plan ends. Canceling, getting a refund, or downgrading to an ineligible plan (Free, Pro, and Enterprise aren't eligible) stops new credits at that point.
- [ ] Note the expiry date in the **Promotional credits** section of the Console Billing page. Credits you already hold keep working until then.

**Upgrading from Max or Ultra to Team**
- [ ] Expect the link to your Max or Ultra plan to end.
- [ ] Schedule the new claim. A Team owner can claim the team's credits once the Team plan has been active for 7 days, not before.

**Adjusting Team seats**
- [ ] Count new seats toward the next billing month's credit, not the current one.
- [ ] Remember that removed seats remain until the plan renews; the credit might shrink afterward.
- [ ] Keep the $500 USD cap on the pooled balance in your estimate.

**If the new credit is smaller or delayed**
- [ ] Review the two main cost drivers: the model you chose and how often the application runs.
- [ ] Assign each task a model that fits it.
- [ ] Use prompt caching where the same context is sent repeatedly.